**`cma-server` and `cma`: one restart in each namespace**

`cma-server` and `cma` are the two Kubernetes namespaces in which a restart completes the renewal of the egress gateway certificate for self-hosted Claude Managed Agents. Renewal takes place while no session runs. After recreating the certificate authority and the gateway key, run:

```bash
kubectl -n cma-server rollout restart deployment -l anthropic.com/role=server
kubectl -n cma rollout restart deployment/cma-egress
```

The first command restarts the servers, and the second restarts the gateway.